The Zoom plugin's Meeting SDK Windows reference names the items to select in the Visual Studio Installer before developing against the Zoom Meeting SDK on Windows. Two are required without qualification: the "Desktop development with C++" workload and the Windows 10/11 SDK. A third, C++ CMake tools, is marked optional and is meant for projects that build with CMake.